Some plants have their open RFQs and supplier tracker in `CLAUDE.local.md` or in Cowork project memory, with no Open work page. A Claude for Manufacturing skill reads that older block and transfers it at its next write, leaving the old copy undeleted and no longer updated. This is the second stop in a fixed lookup order: the page itself comes first (`install --kind work`, blocks at `work_path`), a pasted table comes third, and asking the person comes fourth. Skills never rebuild a send history. The `plant_setup.py` command for the transfer is:

```
migrate --from <that file> --company <company>
```